An IP specialist at a medical-device startup is tired of copying docket entries by hand and wonders whether renewal tracking can pull from the firm's existing software. The portfolio skill in Anthropic's claude-for-legal ip-legal plugin says it works much better connected via MCP to an IP management system (IPMS), naming Anaqua, Clarivate IPfolio, AppColl, Patrix, Alt Legal and FoundationIP. A connected IPMS supplies the full docket, maintenance fee schedules and incoming correspondence in one place. If the register is empty and such a system is connected, the skill offers to pull the portfolio and initialise the register. A direct USPTO connection via customer number is not currently available as an MCP; it is on the wish list in `CONNECTORS.md`. With neither connection, she can paste her docket or upload a spreadsheet.